Site supervisors at a construction firm log defects on tablets, and each evening a C# backend posts a message into a running Claude session asking for a rundown of open defects. The developer wants that send recorded as part of the backend's own evening step.

Session events sent through the Anthropic C# SDK can be traced under an application's OpenTelemetry span, a record of one operation. Create an `ActivitySource`, start an activity, and put the send inside the block:

```csharp
var source = new ActivitySource("MyService");

using (source.StartActivity("summarize_issues"))
{
    // parameters holds a user.message event.
    await client.Beta.Sessions.Events.Send(session.ID, parameters);
}
```

The call is under `client.Beta` and takes the session's ID plus `parameters` holding a `user.message` event. The backend's span then contains the SDK span, which contains the API span. Add `"MyService"` to the tracer provider with `AddSource`, alongside `com.anthropic.sdk.csharp*`.